# Troubleshooting: the Claude Agent SDK does not find my skill

**Symptom:** you wrote a skill (a `SKILL.md` file of instructions in its own directory), but your Claude Agent SDK session behaves as though it doesn't exist. Three checks apply.

**Check 1: the setting sources.** The option `setting_sources` in Python, or `settingSources` in TypeScript, governs the filesystem locations that the SDK loads skills from. Skills arrive through the `user` and `project` sources. Setting the option yourself and leaving those two out means that nothing is discovered, and `skills="all"` does not make up for it.

```python
# No skills load
options = ClaudeAgentOptions(setting_sources=[], skills="all")

# Skills load
options = ClaudeAgentOptions(
    setting_sources=["user", "project"],
    skills="all",
)
```

**Check 2: the working directory.** The SDK looks for `.claude/skills/` in the directory that the `cwd` option names, and then in each parent directory as far up as the repository root. The search runs upward, so `cwd` has to be the directory that contains `.claude/skills/` or somewhere beneath it, inside the same repository.

```typescript
const options = {
  cwd: "/path/to/project", // .claude/skills/ here or in a parent directory
  settingSources: ["user", "project"],
  skills: "all"
};
```

**Check 3: the files themselves.** Confirm that each `SKILL.md` really sits where the SDK expects it. Project skills, which belong to the current project only, and personal skills, which apply across all your projects, live in different places, so there is a command for each:

```bash
# Project skills
ls .claude/skills/*/SKILL.md

# Personal skills
ls ~/.claude/skills/*/SKILL.md
```

A skill that neither command lists is not stored in either of those two locations.